Production multi-agent systems often use more than one coordination design at once, according to Anthropic. The reason given is that the designs work as building blocks, so adopting one does not rule out another. The claim covers five patterns: shared state, message bus, agent teams, orchestrator-subagent and generator-verifier. Anthropic sets out all five, along with this point about combining them, in the post titled "Multi-agent coordination patterns: Five approaches and when to use them."